Sofia maintains the virtual-tour feature on a real estate site, and the code that displays the agent's camera was copied from an older example. She wants to know the current way to put a participant's picture on the page.

In the Zoom Video SDK for Web, `renderVideo()` is deprecated, and the partner-built Zoom plugin's reference says to use `attachVideo()` instead. The method returns a VideoPlayer element, and the application appends that element to the DOM itself.

```javascript
import { VideoQuality } from '@zoom/videosdk';

const stream = client.getMediaStream();
await stream.startVideo();

const videoElement = await stream.attachVideo(userId, VideoQuality.Video_360P);
document.getElementById('video-container').appendChild(videoElement);
```

The order shown is to start the camera, attach with a user ID and a quality, and then call `appendChild` on the container. `getMediaStream()` must come after `join()`.